# Help desk ticket: a new AWS account cannot reach Claude Platform on AWS

**Reported:** A team that had used Claude on Amazon Bedrock opened a fresh AWS account for Claude Platform on AWS, Anthropic's own Claude service offered through AWS. Their script authenticates with an API key under a custom IAM policy that lists only `aws-external-anthropic` API actions such as `CreateInference`.

**Update 1.** All requests from all principals, administrators included, ended in a federation error. The account had never used the platform, and outbound web identity federation had not been enabled. This is done once per AWS account, before the first request. The team had not met the step before because Bedrock does not require it.

**Update 2.** With federation enabled, we compared the custom policy with what an API key caller needs and found three gaps:

| Missing action | Note |
| --- | --- |
| `aws-external-anthropic:CallWithBearerToken` | Needed for API key authentication. It is route-less and binds to no workspace ARN, so it goes on `"Resource": "*"`. |
| `sts:GetWebIdentityToken` | Needed by every caller. |
| `sts:TagGetWebIdentityToken` | Needed by every caller. |

Lacking either STS action produces a different failure from the federation error: a 403 `permission_error` whose message names the denied action. It occurs even when the `aws-external-anthropic` actions are granted.

**Update 3.** The team asked why their administrator would not hit that 403. Administrator access covers both STS actions, as do the AWS managed policies `AnthropicFullAccess`, `AnthropicLimitedAccess` and `AnthropicReadOnlyAccess`. A hand-written policy must grant them itself.

**Resolution:** Federation was enabled for the account, and the three actions were added to the custom policy.